**Why is my Managed Agents session rejecting `user.message` with a 400 after it hit its spending cap?**

That rejection is how session budgets work in Claude Managed Agents (beta). A budget is a hard ceiling on the session's list cost, meaning its consumption priced at public list rates. While a session is at or over that ceiling, the only events it takes are ones that settle work already underway:

- `user.tool_confirmation`
- `user.tool_result`
- `user.custom_tool_result`
- `user.interrupt`

A `user.message` would begin new work, so it fails, as does any other event that starts something new. The 400 error names the list of accepted events. Before sending your message, update the session to change or remove its budget.